Two deliverables are due for an architecture studio: a plain HTML announcement page and a React portfolio. In Claude Opus 4.6's first drafts, small effects are sprinkled over buttons, icons and captions, while the opening view simply appears all at once.

Anthropic's sample `<frontend_aesthetics>` system prompt, written to encourage better frontend design, has a motion instruction that covers both projects. For HTML it tells Claude to prioritize CSS-only solutions, which suits the announcement page. For React it says to use the Motion library when that library is available, which applies to the portfolio if the project has it. On where to spend the effort, it favors high-impact moments: a single well-orchestrated page load, with elements revealed in a staggered sequence through `animation-delay`, over micro-interactions scattered around the page.

The developer adds the snippet to the system prompt, including this bullet:

```text
- Motion: Use animations for effects and micro-interactions. Prioritize CSS-only
solutions for HTML. Use Motion library for React when available. Focus on high-impact
moments: one well-orchestrated page load with staggered reveals (animation-delay)
creates more delight than scattered micro-interactions.
```